Agent Skills load into Claude's context in stages. At startup, only the metadata of every Skill is pre-loaded, and that metadata consists of the name and the description. The Skill's main file, `SKILL.md`, is read only when that Skill becomes relevant. Any additional files in the Skill are read later still, and only as needed. As a result, not every token written into an Agent Skill has an immediate cost.